**`--no-session-persistence` in Claude Code**

The `--no-session-persistence` flag tells Claude Code to skip writing the session's transcript to disk. As a result, the session can't be resumed afterward. The flag works only in print mode, the non-interactive mode started with `-p`:

```bash
claude -p --no-session-persistence "query"
```

The flag doesn't stop every write. Some session files are still saved to disk even when it is set, so it should be read as skipping the transcript specifically.